**How does Ramp's CTO split work between background agent sessions and Claude Code on his own machine?**

Rahul Sengottuvelu said on Office Hours with Boris Cherny that his setup had become increasingly background-heavy. Most of his sessions gather information, such as why memory is spiking on a service or how a project could get done faster, and he fans out many of them to collect context. Local Claude Code is usually for more hands-on programming, closer debugging, or when he needs more services or context on his computer. He gave two reasons for the shift: Ramp runs so many services that multiple local dev instances quickly become a constraint, and he thinks the latest models at the time of the interview, which centered on Fable, need much less hand-holding.